**Local and Remote Sessions in the Claude Compliance API**

The Claude Compliance API groups its session endpoints under the path `/v1/compliance/apps/sessions`. Two kinds of sessions live there, local and remote, and each has its own branch of the URL. Five endpoints make up the group, and every one of them is called with GET.

Each branch begins with a listing. A request to `GET /v1/compliance/apps/sessions/local` returns local sessions across the organizations the API key may read. Its counterpart, `GET /v1/compliance/apps/sessions/remote`, has the same scope and returns remote sessions. A remote session is a Cowork session that runs in an Anthropic-managed cloud environment.

The local branch has an endpoint for fetching a single session by its identifier: `GET /v1/compliance/apps/sessions/local/{local_session_id}`. Among the five Sessions endpoints, the remote branch has no matching single-session call; its two endpoints are the listing and a messages endpoint.

| | Local | Remote |
|---|---|---|
| List sessions | `GET /v1/compliance/apps/sessions/local` | `GET /v1/compliance/apps/sessions/remote` |
| Retrieve one session | `GET /v1/compliance/apps/sessions/local/{local_session_id}` | none among the five |
| Path parameter | `local_session_id` | `claude_remote_session_id` |
| Number of endpoints | three | two |

The path parameters differ as well. Local URLs take `local_session_id`, while the remote messages URL takes `claude_remote_session_id`. For both listings, the organizations that the key may read set the range of sessions returned.